**`claude_code.managed_settings_resolved`**

`claude_code.managed_settings_resolved` is a log event that Claude Code sends to an organization's OpenTelemetry collector. It shows that Claude Code received the settings from the Enterprise Admin Console when two attributes line up: `managed_settings.trigger` is `startup`, and `managed_settings.sources` includes `remote`. In the record's `event.name` attribute the name appears as `managed_settings_resolved`. To receive the event, an admin fills in **OTLP endpoint** on the console's **Telemetry & updates** page.